"What do you notice?" and "Investigation" are samples of the plain inquiry language that students should see at the top of each part of their science pages. Claude writes such headings itself, composing them straight into the sections of the document. The instruction comes from `references/science.md` in `k12-lesson-plan-creation`, the lesson-building skill in Anthropic's GitHub repository anthropics/k12-teacher-skills.